A Claude API request that picks up after the server timeout, or after reaching `max_tokens`, isn't handed to another model even if it includes `fallbacks`. In the cases where a second model does step in, expect the interrupted text to be written again from its start. These two rules describe how server-side fallback, the beta feature for retrying refused requests, works with Resumable Messages.